**Preflight checklist before sending a cost report request by project tag**

Several `400` errors from the Usage and Cost Analytics API can be avoided by checking the request before it goes out. This list covers reports that group or filter by project tag, a beta capability behind the header `analytics-usage-cost-2026-08-24`. A project tag has a key, which is the tag's name, and a value for each tagged project.

1. **Tooling.** Update the SDK or the `ant` CLI, whichever you use, to its newest release before investigating anything else.
2. **Access.** Confirm that your organization has access to project tags. Without it the API answers `400`.
3. **Key ownership.** Check which organization issued the key. A parent organization's key can't group or filter by project tag, and the attempt returns `400`. Use the Analytics API key of each child organization.
4. **Tag key.** Open https://claude.ai/admin-settings/tags in claude.ai and compare the key that you group by with the tag's name there. Grouping by a key that the organization never created is rejected.
5. **Filter size.** Count every tag value in the request's filters. The ceiling is 20 in total, so 12 values on one key and 9 on another make 21 and fail. Spread a longer list over several requests, such as 20 and then 15 for a list of 35.
6. **Grouping limits.** The API also limits grouping by project or project tag. If a request breaks one of those limits, the `400` message states which, so read the message and reshape the request to fit.